**`denyWrite` wildcards on Linux and WSL2**

`sandbox.filesystem.denyWrite` is the Claude Code setting that binds sandboxed commands, listing paths they are denied from writing. On Linux and WSL2, an entry in it that contains a wildcard is skipped. The HIPAA settings example in the anthropics/claude-code GitHub repository therefore tells organizations to spell paths out on those two platforms when they extend the list.